**We built our EFS bucket's IAM roles with in-house scripts. How do we recreate them?**

*No CloudFormation or Terraform on our side. The roles are gone and Anthropic can't reach the bucket. Can we pick new role names and write policies that look about right?*

No, the roles must match the originals. For a customer-owned Amazon S3 bucket used with Enterprise Frontier Safeguards (EFS, in beta) and set up with your own tooling, create the roles again under the same names. Take the trust policies and permissions from the file you got from the **Connect storage** dialog, and apply them as written there. If nobody kept that file, contact your Anthropic account team.